While sketching a record button for a webinar production tool, an engineer asks which operations the Windows app can perform on a Zoom recording. The partner-built Zoom plugin (anthropics/knowledge-work-plugins) lists six methods on `IMeetingRecordingController`, the recording interface of the Zoom Meeting SDK. `SetEvent(IMeetingRecordingCtrlEvent*)` attaches the listener that receives recording callbacks. `IsSupportLocalRecording()` says whether local recording is supported, and `CanStartRecording(bool, unsigned int)` checks whether recording can begin. `RequestLocalRecordingPrivilege()` asks for permission to record locally. `StartRecording(time_t&)` and `StopRecording()` begin and end the recording. In the plugin's example, where `g_recordController` points to the controller, the check looks like this:

```cpp
// false = local recording, 0 = current user
SDKError err = g_recordController->CanStartRecording(false, 0);
```

A result of `SDKERR_SUCCESS` means recording can start, and `SDKERR_NO_PERMISSION` means permission is missing.